**Wrong results with no error message**

A staff member asks Claude for a projector room at 2 p.m. and ends up booked at 2 in the morning in a room without a projector, and nothing reported a failure. This can happen when an MCP tool's description omits a limit or an input convention, which forces Claude to guess. In this case the room-booking tool `find_available_rooms` ignores equipment and reads `hour` on a 24-hour clock. Its developer knew both facts and left them out of the description, which Claude reads in place of the tool's code.